**Odd one: I opened a new Code session in Claude Desktop, typed half a message, never sent it, and my project's hooks ran anyway. How?**

The session had already started. For third-party (3P) deployments, Claude Desktop v19.28495.1 (2026-12-15) changed new Code sessions in a folder on the computer so that they can start while the person is still typing.

When the folder is trusted, an early start means that the folder's hooks and MCP servers run, even if nothing is ever sent. Sending the first message is therefore no longer what decides whether they run in a trusted folder.